# How to prepare Windows PCs for SSH through OpenSSH in Claude Desktop (third-party deployments)

Claude Desktop v4.16336.0 (2026-11-03) made a breaking change to SSH Code sessions in third-party (3P) deployments, where the app runs on an organization's own provider setup. Windows began reaching hosts new to the device through Microsoft OpenSSH 9.4 or newer instead of the app's built-in SSH library. On PCs that keep no app data, every host counts as new.

1. **Check the OpenSSH version.** Confirm that each PC has Microsoft OpenSSH 9.4 or newer.
2. **Update rules that allow SSH by program.** Over OpenSSH, which became the default, `ssh.exe` opens the connection and `Claude.exe` no longer does. Allow `ssh.exe` too in firewall and endpoint rules. When `ssh.exe` starts but can't reach the network, the connection fails, and the built-in library does not take over.
3. **Leave room in login limits.** Each connection signs in at least twice and holds those sign-ins open, so a per-user login limit on the host needs spare capacity. A one-time code or push is requested at each sign-in. The sign-in dialog offers Remember password, which can be turned off.
4. **Check Linux hosts for AppArmor.** On hosts where AppArmor stops the sandbox, such as Ubuntu 24.04 over SSH, the release let shell commands that used to fail run unsandboxed. `coworkEgressAllowedHosts` and `allowedWorkspaceFolders` don't limit those commands. Adding an AppArmor profile for bubblewrap on the host restores the sandbox.

To stay on the library, set `sshTransport` to `builtin` everywhere you manage settings. That value reaches beyond Windows: Mac and Linux devices then use the built-in library as well.